**Does deleting a session remove its risk review?**

*I figured that risk detection reviews in self-hosted Claude Managed Agents get cleaned up with their sessions, or age out after some default period. True?*

Neither happens. A review stays after you delete the session, and your database keeps reviews with no expiry unless you configure one.

The control is `risk_detection.retention_age` (environment variable `CMA_RISK_DETECTION__RETENTION_AGE`). It sets how long reviews and past checks are kept. There is no default value, and with no value nothing gets deleted.

To have reviews removed after some time, set the key in the server's settings file and apply the change. On Docker Compose and Kubernetes, it goes in the file, not in a variable. Choose the value carefully, since that deletion can't be undone.